Cloud platform integrations for the Anthropic Java SDK are distributed as add-on artifacts, each platform having an artifact of its own. None of them is included in the core `anthropic-java` library. A project that uses one keeps `com.anthropic:anthropic-java` in its Gradle or Maven build, since that artifact provides `AnthropicOkHttpClient`, and declares the platform's artifact next to it. The version numbers have to be the same: with `anthropic-java` at 3.27.0, the add-on is also set to 3.27.0.